**Declaring MCP Apps support with a MIME type**

A Model Context Protocol (MCP) client that supports the MCP Apps (UI) extension with the MIME type `text/html;profile=mcp-app` states both things in one capability entry. Under schema version 2026-07-28, the MIME type goes in a `mimeTypes` array inside the extension's settings object. That object is placed in the `extensions` field of `ClientCapabilities` under the key `io.modelcontextprotocol/ui`:

```json
{ "extensions": { "io.modelcontextprotocol/ui": { "mimeTypes": ["text/html;profile=mcp-app"] } } }
```